**Q: I'm writing a parser for the Claude Tag channel update response. What top-level fields should I expect on a 200?**

Anthropic's example 200 response for the Claude API's beta Update Slack Channel endpoint (`POST /v1/organizations/claude_tag/slack_channels/{id}`) has seven top-level fields: `id`, `created_at`, `updated_at`, `type`, `settings`, `sources` and `slack`. The `type` value is `"slack_channel"`, and the timestamps look like `"2019-12-27T18:11:19.117Z"`.

Slack's own identifiers are nested in the `slack` object:

```json
"slack": {
  "channel_id": "C0456EFGH",
  "workspace_id": "T0123ABCD"
}
```

Read `slack.channel_id` for the Slack channel and `slack.workspace_id` for the Slack workspace. Both `settings` and `sources` are objects with further fields inside, and the whole response is a `BetaClaudeTagSlackChannel` object.